# Deciding whether a runner VM has direct Anthropic API access

With Claude Code's self-hosted Agent Proxy (public beta), the nftables egress rule on a Linux runner VM sends Anthropic API calls through the proxy. Traffic from the runner's user, `claude`, jumps to a chain named `runner`, while other users' traffic is accepted. Besides most loopback traffic and replies from the health port, that chain accepts two destinations and rejects the rest, including DNS on port 53:

```text
ip daddr <proxy-ip> tcp dport 8443 accept
ip daddr @direct_api tcp dport 443 accept
```

The `direct_api` address set, empty in the example rule, therefore decides whether the runner can reach the API directly.

**Open until the next reload or reboot.** Add a hosts entry for `api.anthropic.com`, then add the Anthropic API's IPv4 inbound range on the VM:

```bash
sudo nft add element inet claude_runner direct_api '{ <api-range> }'
```

**Open across reloads and reboots.** Choose this for runners that register directly. The same hosts entry is needed, and the range goes into `/etc/claude-runner-egress.nft`:

```text
set direct_api {
  type ipv4_addr
  flags interval
  elements = { <api-range> }
}
```

**Closed.** Delete the `elements` line if you added it, and clear the set on the VM:

```bash
sudo nft flush set inet claude_runner direct_api
```

Whichever you choose, apply edits to the file with `sudo systemctl reload claude-runner-egress`. Avoid `stop` and `restart` on that unit, because either one stops the runner and you then have to replace the VM.

If a network firewall outside the VM also limits outbound traffic, allow the Anthropic API there too for as long as direct access is open.